**Q: I always leave my laptop open while Cowork runs, since I assumed it works on my machine. Is that necessary? I'd love to check on it from my phone instead.**

For sessions in the cloud, it usually isn't. Claude Cowork runs sessions remotely, so Claude keeps working when you close the laptop or walk away. Your sessions and files are stored with your Claude account and follow you across desktop, web and mobile. You can start a task on one surface, steer it from another, and collect the finished output wherever you happen to be.

The exception is work that reaches things on your computer. Local file access, browser use and computer use need the Claude Desktop app for macOS or Windows to be open and connected, even though the session itself runs in the cloud.